**Claude's approval page versus the permission screen**

Claude's approval page is where a person approves the developer's sign-in request, the request to `auth.claude.com` asking who they are. It is distinct from the permission screen, the developer's own page where the person allows an OAuth client such as Claude to access their account with the developer. Sign-up from a connector (beta) involves both pages, and the permission screen is something the developer needs before beginning to build.